**Four mistaken beliefs about web access in Claude Managed Agents**

Claude Managed Agents includes two web tools in its prebuilt toolset, `agent_toolset_20260401`: `web_search` finds pages and `web_fetch` reads a URL. Each belief below sounds reasonable and is wrong.

*"My self-hosted environment controls where the web tools go."* It does not. Both tools execute on Anthropic's servers in every environment type, so a self-hosted environment puts no limit on the hosts they reach. A cloud environment with `unrestricted` networking does not limit them either. Among the networking choices, only `limited` restricts them, and it does so through the environment's `allowed_hosts` list.

*"An empty `allowed_hosts` affects only the sandbox."* With `limited` networking, the list applies to the web tools as well. When it names no hosts, `web_fetch` never returns a page and `web_search` never returns a result, even though both tools are enabled on the agent.

*"If an admin disables web search, running sessions will stop."* The organization's web search and web fetch settings, on the Console's Capabilities page at `https://platform.claude.com/settings/capabilities`, do apply to sessions. Turning a tool off there makes each call to that tool return an error result to the agent, and the session carries on. An application that watches only for a stopped session will miss the change.

*"`max_content_tokens` bounds everything that a fetch brings in."* This `web_fetch` setting takes a positive integer, for example `50000`, and caps the fetched text that enters the agent's context. Binary content falls outside the cap, so a fetched PDF is not limited by it.